**Q: I process a pile of independent records through the Claude API, one request at a time, and the whole job has to finish sooner. What are my options?**

Two levers shorten a job as a whole. You can run the independent tasks concurrently, or pack several items into each request.

Each brings a constraint. As you push more work through at once, rate limits become the bound on how quickly the job can finish. Packing changes what the model reads, because a request now holds several records where it used to hold one. Check a packed version on your eval to confirm that quality held before adopting it.